**What is the PandaDoc thing in the Claude Marketplace?**

PandaDoc appears in the Claude Marketplace as a connector, an add-on that links Claude to an outside service. Its listing carries the tagline "Create, send, sign and track documents." According to that listing, PandaDoc lets you create documents, send them out for signature and track them, all directly from a Claude conversation. In practice you describe the document task in chat, such as sending a proposal to a client or checking which contracts still lack a signature, and the work happens from there. The listing page has an "Add to Claude" button.